Headers from a tool runner's responses can't be obtained by appending `.asResponse()` in the Anthropic TypeScript SDK. Most methods give back an `APIPromise`, a promise on which that call is available, but the beta helper `client.beta.messages.toolRunner()` is one of the exceptions. When an application built on this helper has to look at response headers, the feature to reach for is SDK middleware.